AWS Agents, a plugin in the Claude plugin marketplace for building, deploying and operating AI agents on AWS, goes beyond initial setup. Its listing names skills for agent memory and for Cedar policies. It also names skills for evaluation and observability, and for debugging, where the material being debugged is traces and logs. These five areas appear in the listing between the orchestration skills and the production hardening skills.